Marketing lead Oluwaseun has two requests for his firm's entry in the Claude Connectors Directory. He hopes Anthropic will polish the rough blurb about their warehouse-inventory connector, and he wants the disclaimer on the card reworded to match the brand's voice.

Neither is possible. The detail card description is written by the connector author in the submission portal at claude.ai/directory/manage, and Anthropic can't edit it. The disclaimer text shown on connector cards is general and isn't customizable per partner, so it can't be tailored to his firm.

The practical step is to finish the copy in-house and have whoever submits the connector enter the final wording in the portal. It needs to be correct as well as polished, because submitting a connector includes agreeing to provide accurate descriptions and documentation.